**Can the `issuer_url` I give Anthropic be just a label, or does it have to line up with something in our SPIFFE tokens?**

It has to line up. In Workload Identity Federation for the Claude API, the federation issuer's `issuer_url` and the `iss` claim on your JWT-SVIDs (the signed JWTs your SPIFFE issuer produces) must hold the same value. Anthropic matches a token's `iss` against the registered issuer during validation.

In `discovery` mode, that shared value is the public URL of your trust domain's OIDC discovery endpoint. If the endpoint lives at `https://oidc-discovery.prod.example.com`, register that as `issuer_url` and have your issuer emit it as `iss`. With SPIRE, the `jwt_issuer` server setting controls `iss`.